A usage analysis should not expose information about a single person or a small group of customers. Anthropic guards against that outcome with several privacy safeguards, among them automated verification of results and minimum aggregation thresholds. These safeguards operate in Clio, Anthropic's privacy-preserving analysis system, whenever it is run for research purposes or to study in aggregate how Anthropic's products are used. A different Clio version, used for safety work, can have its results linked back to accounts.